**Q: So I'd love for Asana to call my server when something changes. I've heard there's some kind of handshake at the start. What does my endpoint have to do?**

You create the webhook with `POST /webhooks`. Per the asana-api skill's reference in Anthropic's claude-tag-plugins repository, the body's `data` object holds `resource` (the gid, or string identifier, of the object to watch), `target` (your HTTPS URL) and optional `filters`.

```json
{"data": {"resource": "RESOURCE_GID", "target": "https://example.com/hook"}}
```

Asana then sends a handshake `POST` to `target` with an `X-Hook-Secret` header. Your endpoint confirms the webhook by echoing that header back with a `200` status. Later deliveries carry a different header, `X-Hook-Signature`, which is an HMAC-SHA256 of the body.